**Making gateway sessions compact at 200K without prompting developers**

Administrators of a Claude apps gateway can move compaction in Claude Code terminal sessions to the 200K boundary, and developers won't be asked to approve the change. No model is exempt, so an ID with the `[1m]` suffix compacts there too. The change is one environment variable in the policy's `env` block in `gateway.yaml`, named `CLAUDE_CODE_AUTO_COMPACT_WINDOW`:

```yaml
managed:
  policies:
    - match: {}
      cli:
        env:
          CLAUDE_CODE_AUTO_COMPACT_WINDOW: "200000"
```